**What carries diffs, selections and diagnostics between Claude Code and JetBrains**

Diffs that open in a JetBrains IDE's native viewer, selections picked up for `@`-mentions, and inspection diagnostics that Claude reads all depend on one connection. The Claude Code CLI makes it automatically to a local Model Context Protocol (MCP) server that the active plugin runs. You won't find that server listed in `/mcp`, since there are no options to set. It does matter if your organization allowlists MCP tools using a `PreToolUse` hook. The server's name is `ide`.